# Four wrong assumptions about leaving an EFS bucket on Google Cloud

With customer-owned storage, a feature of Enterprise Frontier Safeguards (EFS, in beta), a workspace's Sealed Safety Data goes to a bucket that you own. Each belief below can lead to a mistake when that bucket is retired.

**"Canceling the subscription disconnects the bucket."** On Claude Models on Google Cloud (Anthropic managed), a canceled subscription leaves each workspace on its bucket, and so does a deleted project. Complete the steps to stop using the bucket before you do either.

**"Draining means that the writes are over."** The status turns to **Draining** (`draining` in the Admin API) after the last workspace is detached. It can appear early and carries no end date, so don't rely on it. Send test requests without sensitive data from each workspace, and repeat this listing until no new objects show up:

```bash
gcloud storage ls --recursive --long gs://acme-claude-retention/8a3f2c1e-5b7d-4e9a-a1c6-2f4e8d0b7c35/safeguards-data/slab/
```

**"Disabling the key locks Anthropic out."** It doesn't, because Anthropic's accounts are still able to list and delete. Cutting access early is also a mistake: after Anthropic stops writing, it needs access to read stored data and to delete whatever has expired. Talk to your Anthropic account team, and remove the grants only when they confirm that Anthropic no longer uses the bucket.

**"Legacy ZDR keeps the workspace on EFS."** The **Legacy ZDR** (Legacy Zero Data Retention) card, when a workspace's **Data retention** page in the Claude Console lists it, takes the workspace off EFS. On Claude Models on Google Cloud (Anthropic managed), using EFS again afterward means creating a new workspace on the **Enterprise Frontier Safeguards** card.